**I've been treating `respond_by` on a compliance review notice as the last moment we can respond to the case. Is that right?**

That reading is unsafe. In the Claude API's beta Compliance API, `respond_by` on a notice from `GET /v1/compliance/review/notices` is the time by which Anthropic asks for an answer. It is a date-time, or null when there is no deadline.

The field isn't the cutoff for the case itself. Missing `respond_by` changes nothing on a case, and the time to respond to a case can end before `respond_by` arrives. If a notice asks you to respond to the cases in its `case_ids`, don't assume they remain open for a response until that timestamp.